# How to find out why a Claude Code plugin hook never fires

A hook is a command that Claude Code runs when an event occurs. Sometimes a plugin's hook loads with no error and still does nothing. Work through these checks in order.

**1. Rule out a name collision.** Inside your session, run `/plugin` and open the plugin's details. Look for a note that begins `Its hooks.json hooks do not run`. That note means a second enabled plugin has the same name, and its hooks were registered in place of this plugin's hooks. If no such note appears, move on to the hook's definition.

**2. Compare the event name letter by letter.** Claude Code treats event names as case-sensitive. `PostToolUse` is a valid name, and a spelling such as `postToolUse` does not match it.

**3. Compare the matcher with the tool name.** For a tool event such as `PostToolUse`, the hook's `matcher` has to match the name of the tool.

**4. Cause the event deliberately.** Turn on debug logging, then do something that produces the event. For a `PostToolUse` hook, ask Claude to edit a file.

**5. Open the debug log.** A hook that ran appears in the log together with its exit code.

The order matters in one place: the `/plugin` check comes first, because the collision note explains the silence without any mistake in the hook's event name or matcher. Steps 2 and 3 inspect the definition, and steps 4 and 5 let you watch the hook run.